**The `done` flag in the Managed Agents reference loop (Python)**

`done` records whether the current turn of a Claude Managed Agents session (beta namespace) is over. It turns true solely on `session.status_idle` with a `stop_reason.type` other than `requires_action`, and pending calls are cleared at that moment. `session.status_running`, `user.message` and `user.define_outcome` set it back to false. Calls are also cleared on `session.status_terminated` or `session.deleted`. The loop needs Python 3.11+ and `anthropic` 2.19.0+.

```python
case "session.status_idle":
    done = event.stop_reason.type != "requires_action"
    if done:
        calls.clear()
case "session.status_running" | "user.message" | "user.define_outcome":
    done = False
case "session.status_terminated" | "session.deleted":
    calls.clear()
```